To have Power Query M transformations reviewed for Power BI, along with data types, joins, query folding, and data quality, a Claude user can look to the marketplace plugin Power BI Skills - Automations.app. Its listing puts all five of those review subjects under a single skill, and the name given to it is `power-bi-power-query`.